**Q: Does versioning for custom Agent Skills work like a Git commit, where unchanged files are inherited? Also, could I rename the Skill in `SKILL.md` while I'm updating it?**

A: Neither works on the Claude API. Each version of a custom Skill is a complete snapshot rather than a delta, so nothing is inherited from the previous version. If your bundle holds `SKILL.md` and three scripts and you send only the script that changed, the omitted files are not carried over. Upload the full file set every time, even for a one-line fix.

Renaming is ruled out as well. `SKILL.md` is the required file whose YAML frontmatter holds the Skill's `name` and `description`, and the `name` in a new version must match the name that the Skill already has.